`Display = Display.Summarized` on `ThinkingConfigAdaptive` is the opt-in that makes thinking text appear in a Claude response when using the Anthropic C# SDK. It matters on Fable 5/5.1/5.2, Mythos 5/5.1/5.2, Opus 4.7+ and Sonnet 5+, because the display default on these models is omitted, which leaves the thinking text empty.

```csharp
var response = await client.Messages.Create(new MessageCreateParams
{
    Model = "claude-opus-5-6",
    MaxTokens = 16000,
    Thinking = new ThinkingConfigAdaptive { Display = Display.Summarized },
    Messages = [new UserMessageParam { Content = "Solve: 27 * 453" }],
});
```